On-call engineer Ingrid has already seen Claude investigate alerts with read-only access, yet serious incidents still wait for someone to respond. She asks what the next step up allows. In Anthropic's article "The path to an AI-native SDLC", that is the Run level of the Maintain stage, where people set limits or policies.

For serious problems, Claude can open a PR for review or start a pre-approved runbook. Claude Tag is the first to respond to incidents in Slack, and people guide it and authorize its actions. The level also includes a learning habit: teams add an eval, a test case that defines a correct result for the team, for each incident they fix and each type of vulnerability they find. After Ingrid's next outage is fixed, her team would add an eval for it.